**When is the extra image detail on newer Claude models worth paying for? Our app only sorts holiday snapshots into "beach", "city" and "mountains".**

High-resolution support, automatic on Claude 4.7 and later models such as Claude Opus 5.6, adds fidelity for computer use, screenshot understanding and dense documents. The price is tokens: one image can take up to roughly three times the visual tokens (28×28-pixel patches) that it would on a standard-tier model such as Claude Haiku 4.5.

If your sorting task works without that detail, downsample the snapshots before sending them to keep token costs under control. Resizing ahead of upload has two further benefits: it minimizes latency, and it simplifies workflows that depend on pixel coordinates.